**Trusting and displaying MCP server names safely**

A tool name prefix such as `mcp__<server>__` and a server's registered name may look like good identifiers, yet a TypeScript Agent SDK application should not grant trust based on either. A name coming from any server other than the application's own in-process one is untrusted text, so escape it before showing it in a UI. Trust belongs to the origin of the server's definition, which `McpServerProvenance` exposes as `source` in Agent SDK v0.3.274 or later. Only the value `sdk` identifies an in-process server the application registered.